Hana builds internal tools for a sales team. Her service receives automatic notifications from the meeting platform and does all its slow follow-up work before it sends any reply. She wants to know whether that design is sound.

Those notifications are webhooks, and step five of the REST API runbook in the partner-built Zoom plugin, from Anthropic's knowledge-work-plugins repository, covers webhook-driven workflows. It applies when a pipeline is event-driven, as hers is.

The runbook's advice has two parts. First, validate webhook signatures and retry behavior. Second, respond quickly and process asynchronously. Hana's service does the opposite of the second part, so she should change its order: reply to the Zoom webhook promptly, and run the slow work separately afterward. She should also confirm that her handler validates signatures and check how retries play out.